**Should I tell people why Claude rejected their product review, or is silently dropping it fine?**

Tell them. When you moderate content with the Claude API in production, the recommended practice is to give informative, constructive feedback whenever input is blocked or a response is flagged, so the user understands the reason and how to rephrase appropriately. You can get that text from Claude in the same request. Ask for a JSON verdict with `violation`, `categories` and `explanation` fields, then surface the explanation. In Python, with `assessment` holding the parsed JSON:

```python
if assessment["violation"]:
    print(f"Explanation: {assessment.get('explanation')}")
```

In Anthropic's example prompts `explanation` is optional and is requested only when a violation exists, so clean messages have nothing to display.